`thinking` blocks can open a Claude Sonnet 5.5 response, so client code should check each content block's type instead of assuming text comes first. Under adaptive thinking with the default `display: "omitted"`, that opening block has an empty `thinking` field. Under `between_tools`, the setting without up-front thinking, it can be a progress update. In that mode, notes between tool calls longer than a sentence or two arrive as `thinking` blocks holding summaries. Return them unchanged with the assistant turn, and the model receives its complete original notes.